**Design note: choosing which eval slice to climb**

When several evals or slices of cases are available for hill-climbing a Claude-powered app (changing it and re-running a fixed eval each round), the preferred one yields the most signal per token. Three properties define that.

**The tuned mechanism drives the score.** The test is an ablation. If the work concerns, say, a memory store that the agent writes to, disable it and re-run the eval. A score that hardly falls shows that the eval is measuring something else, so improvements to the mechanism will stay invisible however much tuning is done.

**Variance is low at small rep counts.** A rep is one repeated run of the eval. Look at the baseline's score for each rep. Wide swings mean that a winning variant looks the same as a lucky one. The two remedies are more reps or a calmer slice.

**The mechanism is inspectable.** Some evals leave evidence of why a variant won: an artifact that the agent wrote and later reused, or a trace of its tool calls. Others give only a difference in scores. The first kind is preferable, because a black-box delta cannot be attributed to a cause and may not generalize.

As an illustration, take two candidate slices. On slice A, disabling memory sharply lowers the score, reps agree closely, and transcripts show the stored notes being read back. On slice B, the score is nearly unchanged without memory and reps scatter. Slice A meets all three properties and is the one to climb.